**Replacing a monthly reminder email with an in-app message**

Priyanka runs IT for an architecture firm whose staff use Claude Desktop through the company's LLM gateway, which caps each person's spending. Every month she emails everyone about the cap, yet people still open tickets when Claude stops answering them.

Claude Desktop can carry that message for her. When a gateway enforces a budget or spend limit, the app can show the gateway's own wording to a user who reaches it. The gateway returns HTTP `402` with her text in a Messages API error body, and the app puts that text in a **Billing issue** card. In the Claude tab, this card needs Claude Desktop 4.4212.0 or later.

She can also reach people earlier. Before the limit, users can be shown their limits under **Settings > Usage**, or warned in the firm's own words.